# How Claude Code parses the launcher value

Claude Code can start its own processes through a corporate launcher named by the `CLAUDE_CODE_PROCESS_WRAPPER` environment variable (v2.1.208 or later) or the `processWrapper` setting (v2.1.210 or later); Windows ignores the variable. Both accept one format. In the common case the value is just the script's absolute path, such as `/opt/corp/launcher`. Any arguments for the launcher itself follow the path.

The value is an argument list. Whitespace divides it into tokens, and double quotes hold together a token that contains spaces. Single quotes have no grouping power: they are ordinary characters, which makes `'a b'` two tokens.

No shell interprets the value. Variables are not expanded and glob patterns are not matched. An unquoted operator such as `;`, `|`, `&`, or `$(` is rejected as a configuration error, and Claude Code makes no attempt to reinterpret it.

A second notation exists. When the first character is `[`, Claude Code reads the value as a JSON array of strings:

```json
["/opt/corp/launcher", "--profile", "cc"]
```

A settings file holds that array inside a JSON string, with its quotes escaped:

```json
{
  "processWrapper": "[\"/opt/corp/launcher\", \"--profile\", \"cc\"]"
}
```

With either notation, the script receives its own arguments first and the Claude Code command after them. It removes the former and hands the remainder to `exec` exactly as received, without reordering, absorbing, or adding anything. It should also avoid matching on how Claude Code spells its flags, since a value may come as `--flag value` or as `--flag=value`, and a given flag can switch forms between versions.